Documentation day at a weather-alerts startup: one engineer must explain to new hires how each service gets its typed result after Claude has answered. The services span five languages, and the engineer expects one property name to cover them all.

With structured outputs, where Claude replies in JSON that follows a schema, the SDK helpers parse the reply, but each Claude SDK leaves the value somewhere different.

- TypeScript puts it in `response.parsed_output` after `client.messages.parse()`.
- C# exposes it per content block through `block.Parsed()`.
- Java returns it from a text block's `.text()` inside the `StructuredMessage<T>`.
- PHP returns it from `$message->parsedOutput()`, which gives `null` or an error array if parsing fails.
- Go unmarshals it into the struct variable whose pointer was passed as `Schema`. This struct route is in beta and uses `client.Beta.Messages.New`.

In Go, then, the code reads its own variable rather than the returned message.